A developer estimating what a declined Claude request costs needs only the ordinary prices of the model that ran it. No surcharge is attached to the decline, and none is attached to the mechanism that moves the request to a second model. This is how Claude Platform prices refusals (declined requests) and fallback (retries on another model): a billed refusal is priced as a regular request, on every platform.